**File operations in the Claude Compliance API activity feed**

The Claude Compliance API exposes an activity feed at `GET /v1/compliance/activities`, a paginated list of events for the authenticated tenant. Each entry has a `type` string that names the event and an `actor` that identifies who performed it. Three activity types follow a file through the `/v1/files` endpoints, and each one corresponds to a single HTTP call.

| Call | Activity `type` | Object |
|---|---|---|
| `POST /v1/files` | `platform_file_uploaded` | PlatformFileUploaded |
| `GET /v1/files/{file_id}/content` | `platform_file_content_downloaded` | PlatformFileContentDownloaded |
| `DELETE /v1/files/{file_id}` | `platform_file_deleted` | PlatformFileDeleted |

All three carry `file_id`, the file's tagged ID. On an upload it names the file that was uploaded, on a download the file whose content was fetched, and on a deletion the file that was removed. Because the field name is shared, grouping entries by `file_id` brings one file's upload, downloads and deletion together.

The upload activity has one field that the other two lack. `session_id` holds the tagged session ID and is for agent-api only. It is optional and nullable, so a reader of the feed should accept an upload entry in which `session_id` is missing or `null`.

The `activity_types[]` query parameter narrows the feed to these events:

```http
GET /v1/compliance/activities?activity_types[]=platform_file_uploaded&activity_types[]=platform_file_content_downloaded&activity_types[]=platform_file_deleted
```

That filter cannot be combined with `exclude_activity_types[]`. A page may hold fewer than `limit` activities while `has_more` is `true`, so paging continues until `has_more` is `false`.